**`make_options()` in commerce-agents**

`make_options()` is a function in Anthropic's commerce-agents repository, imported from `shopping_agent_sdk` for the shopping agent or `merchant_agent_sdk` for the merchant agent. It returns the pair `(options, toolset)`. Platform variables are added to `options.env` before `ClaudeSDKClient(options=options)` is opened. Because the Claude Agent SDK overlays `env` on the environment the process inherited, only the platform variables have to be listed.

```python
from claude_agent_sdk import ClaudeSDKClient
from shopping_agent_sdk import make_options

options, toolset = make_options()
options.env.update({"CLAUDE_CODE_USE_BEDROCK": "1", "AWS_REGION": "us-east-1"})
async with ClaudeSDKClient(options=options) as client:
    ...
```